**Q: Which admin areas can I delegate with custom roles on Claude Enterprise? I assumed each one comes in both a read-only and an edit version.**

Eight areas can be delegated, and only half of them offer both levels:

| Area | Levels available |
|---|---|
| Identity & Access | View, Manage |
| Billing | View, Manage |
| Analytics | View only |
| Privacy | View, Manage |
| User Management | Manage only |
| Libraries | View, Manage |
| Directory management | Manage only |
| Claude Design Admin | Manage only |

So Analytics has no Manage level, while User Management, Directory management, and Claude Design Admin have no View level. You set these on the Permissions tab of the role editor, and they affect only members whose role is set to "Custom."